**I've never handed work to an AI agent before. With Claude Cowork, what do I actually have to tell it, and do I lose sight of things once it starts?**

You supply three things when using Claude Cowork, Anthropic's knowledge work agent: the goal, the desired outcome and the cadence, meaning how often or on what rhythm the work should happen. Claude then lays out the steps and does the work. You are not cut out after that handoff. Anthropic's June 5, 2026 description says Claude keeps you along for every step of the way. The division of labor is that you describe what you want and when, Claude plans and carries out the steps, and you stay involved throughout.